**Q: Am I right that the built-in browser in Cowork has the same protections as the Claude in Chrome extension? And are they enough?**

You're right on the first point. Claude Cowork's built-in browser runs the same safeguards as Claude in Chrome, the extension that lets Claude use your own browser. These include checks that review Claude's actions against what you asked for. They address prompt injection, where instructions hidden in a webpage try to redirect Claude. On the second point, Anthropic does not claim complete protection. It says the measures "meaningfully reduce the risk but can't eliminate it," and for that reason it recommends starting on sites you trust.